You have picked one file from a Claude Managed Agents (beta) session's listing and want a local copy. A single cURL line fetches it: put the file's ID in the path, authenticate with `x-api-key`, set `anthropic-version: 2026-10-21`, and tell cURL where to write the result.

```bash
curl "https://api.anthropic.com/v1/files/$FILE_ID/content" -H "x-api-key: $ANTHROPIC_API_KEY" -H "anthropic-version: 2026-10-21" -o downloaded_file.txt
```

The copy lands in `downloaded_file.txt` because of `-o`, and the endpoint serving it is `/v1/files/$FILE_ID/content`.